**How `effort` is resolved under `agent_with_overrides`**

`effort`, a key of the `model` object, follows a two-step rule when a Claude Managed Agents session (beta, `managed-agents-2026-04-01` header) overrides `model` through `agent_with_overrides`. If the override contains `effort`, that value is applied. If it does not, the session runs at the default effort level of the overriding model. The `effort` stored on the agent is not carried over in either case.

```json
{
  "agent": {
    "type": "agent_with_overrides",
    "id": "agent_abc123",
    "model": { "id": "claude-opus-5-6", "effort": "<level>" }
  },
  "environment_id": "env_abc123"
}
```

Replace `<level>` with the effort level wanted.